**Navigating on command rather than from an index**

Finding your way around a project can be done without first indexing all of it: you can look things up at the moment they matter. That on-command approach depends on having tools for moving through the code, such as one for searching. Claude Code is built this way. It is given a system prompt (standing instructions for the model) plus a series of tools, and these take the place of full codebase indexing.